**Finding something to ask Claude on the current site**

A person who opens Claude beside a web page may not know what to request first. The Claude in Chrome extension addresses this by proposing prompts and giving tips that depend on which site is being visited, so there is always somewhere to begin. These site-based prompts and tips go by the name contextual suggestions.